**Code Mode improvements in Claude Code 2.1.328**

Code Mode, in which Claude Code has Claude run scripts that make tool calls, received several improvements in version 2.1.328. It became faster in auto and bypass-permissions modes through the removal of a 0.75 second pause after most scripts. Shorter tool descriptions improved its token use. It shows the command a script is running, and that command's output, while it runs. An edit that changes nothing no longer stops a script.